Research preview is the current status of MCP tunnels on Claude Platform, and access has to be requested through the form at claude.com/form/mcp-tunnels before a team can try them. The hardening, breach response and teardown guidance for Claude Platform does not carry over step for step to Claude Enterprise. Claude Enterprise defines its own procedures for tracking expiry dates, for responding to a compromised MCP tunnel and for removing an MCP tunnel.